**Why error handling alone misses declined requests**

Code that looks only for API errors won't notice when a safety classifier turns down a request to Claude Sonnet 5.6, because the Claude API answers with a normal response in that case. That response can also name a category for the refusal. The signal to check is the stop reason, which has this value when a classifier has declined:

```text
stop_reason: "refusal"
```